**Q: Is there something in the Claude marketplace for building or tailoring plugins to fit my own company's setup?**

Yes. The Claude marketplace lists a plugin called Plugin Management, found at claude.com/marketplace/plugins/cowork-plugin-management. Its purpose is to help you create, customize and manage plugins that are tailored to your organization's tools and workflows. It therefore covers both making new plugins and adjusting plugins so they suit the tools your organization already uses. The listing page has an "Add to Claude" button, and it describes the plugin in these words: "Create, customize, and manage plugins tailored to your organization's tools and workflows."